**Do I need a lookup table to map preview IDs to final message IDs in Managed Agents?**

No mapping is needed, since there is only one ID. In a Claude Managed Agents (beta) live preview, `event_start.event.id`, the `event_id` on every `event_delta`, and the `id` of the buffered event are the same value. Create an empty entry on `event_start`, then append each `delta.content.text` under `(event_id, delta.index)`. In Python, with events parsed into dicts:

```python
previews = {}

def handle(ev):
    if ev["type"] == "event_start":
        previews[ev["event"]["id"]] = {}
    elif ev["type"] == "event_delta":
        parts = previews[ev["event_id"]]
        i = ev["delta"]["index"]
        parts[i] = parts.get(i, "") + ev["delta"]["content"]["text"]
    elif ev["type"] == "agent.message":
        previews.pop(ev["id"], None)  # render the buffered content instead
```

An errored or interrupted turn may skip the buffered event, so also clear leftover entries on `span.model_request_end`.